An operations engineer notices that a colleague pasted a live Zoom credential into a shared chat while debugging. He wants to cancel it now, and he is not sure which sign-in method produced it.

The method does not matter. According to the zoom-oauth skill in the partner-built Zoom plugin (anthropics/knowledge-work-plugins), revoking an access token works for all authorization types, which the skill lists as Account, User, Device and Client Authorization. The app sends the token to Zoom's revoke endpoint and authenticates with its Client ID and Client Secret, Base64-encoded in a Basic header:

```bash
POST https://zoom.us/oauth/revoke?token={ACCESS_TOKEN}

Headers:
Authorization: Basic {Base64(ClientID:ClientSecret)}
```

The token being revoked travels in the `token` query parameter. Zoom confirms the revocation with this response:

```json
{
  "status": "success"
}
```